The Claude Tag credential fields `token_endpoint`, `issuer`, `audience`, `subject` and `scope` share one size limit of 4,096 bytes, applied to each field separately. On an `oauth2_jwt_bearer` credential, `token_endpoint` is the HTTPS URL that exchanges the JSON Web Token (JWT), and the other four set its `iss`, `aud`, `sub` and `scope` claims. A longer value makes the Claude Tag API (beta, Claude Enterprise organizations only) return `400` with no error code.